Messages, `InvokeModel` and `Converse` each accept the two IDs of an Enterprise Frontier Safeguards (EFS) request on Amazon Bedrock in their own places. The IDs are the end customer's project ID and the `user_profile_id` linked to that project. An API's streaming version follows the same row.

| API | Project ID | `user_profile_id` |
| --- | --- | --- |
| Messages | `anthropic-workspace-id` header | Body |
| `InvokeModel` | `X-Amzn-Bedrock-ProjectIdentifier` header | Body |
| `Converse` | `projectIdentifier` in the body | `additionalModelRequestFields` |

In an AWS SDK, the project ID is passed as `projectIdentifier`.